# Briefing: finding your way around the Zoom Video SDK for Web

**Where this guidance comes from.** Anthropic's knowledge-work-plugins repository includes a partner-built Zoom plugin for Claude, which helps plan, build and debug Zoom integrations. One of its files, the "Singleton Hierarchy: Navigation Guide", explains how to reach each feature of the Zoom Video SDK for Web.

**The guide's summary of the SDK.** It comes down to four points:

- Begin at `ZoomVideo.createClient()`, which gives the client object.
- Get the stream, the object for media operations, only after joining the session.
- Call `stream.` methods for media, and reach features through `client.getXXXClient()` getters such as `client.getChatClient()`.
- Subscribe to events through `client.on()`.

**A rule for late arrivals.** Among its practical rules, the guide says that an app joining a session partway through should render the existing participants after it has joined.

**How the rule uses the client.** Two client calls supply the data. `client.getAllUser()` returns every participant, and `client.getCurrentUserInfo().userId` identifies the app's own user, stored as `currentUserId`. The app then goes through the participants one at a time and attaches video only where this condition holds:

```javascript
user.bVideoOn && user.userId !== currentUserId
```

The first half, `user.bVideoOn`, filters out users whose camera is off. The second half excludes the current user. Attaching video is a media operation, so it belongs to the stream, and the stream is available only after the join.